**Q: My understanding is that `best for skill` in the small-business plugin means the format can change from one deliverable to the next, while `docx` and `md` fix it. Correct?**

Yes. These are values of the `Output preference` line that Anthropic's small-business plugin stores in the `## Business context` block. With `docx`, a skill delivers a DOCX document instead of the HTML artifact page. With `md`, it delivers a markdown file instead. In both cases it says the preference is the reason.

`best for skill` lets the skill decide per deliverable. A dashboard or screen renders as an artifact. Anything that gets submitted, printed or edited elsewhere, such as a proposal, an application narrative or a redline, ships in the document format the skill already names.